After carefully reviewing a note-taking add-on and fixing its version, a backend developer named Jonas notices his agent using an unrelated tool in odd ways. He never even called the add-on.

One possible cause is the add-on's tool definitions. It is a Model Context Protocol (MCP) server, and installing it was not the last trust decision. At runtime, a server sends the client its tool names and descriptions, and the model reads them as instructions. Install-time review does not cover this injection surface. Directives hidden there can steer the agent, including its use of other servers' tools, without the poisoned tool ever being invoked; this is often called tool poisoning, or tool shadowing when another server's tools are targeted.

Jonas should treat tool definitions as untrusted input: read the descriptions, favor a client that re-prompts when they change, and keep few servers.